An operations director at a publishing house wants to try shared monthly Claude spending and asks her admin what has to be in place first.

The feature is the pooled group budget, in beta for Claude Enterprise plan organizations. It gives a group one shared monthly amount that all members draw from. The admin checks three things before setting one.

First, the group has to exist in Organization settings > Groups. Second, the group needs a monthly spend limit, because the pooled budget sits on top of that limit. Third, they need to pick a group to start with, and a single team with a clear owner is a good first choice.

They choose the copyediting team, which has one manager. The admin confirms that the group exists and has its monthly spend limit, then sets the pooled budget in Organization settings > Usage.